**Will Terraform notice what the intern removed?**

An intern at a stock-photo site archived a captioning agent and a service account while clearing out things that looked old. Both were declared in Terraform, and the developer wants to know what the next plan will say.

For an object deleted or archived outside Terraform, the Anthropic Terraform provider's next plan warns that the object is gone and proposes to create it again. The agent (`anthropic_beta_agent`) follows that rule.

The service account depends on the credential that runs the plan. For service accounts, workspace service accounts, and federation resources, a federation profile or login without the `org:admin` OAuth scope gets an error instead of the warning. If the plan stops with an error on the missing `anthropic_service_account`, check whether the profile or login has `org:admin`.